`ant profile set` changes the stored config of an Anthropic CLI profile but does not rebind credentials that were already issued. After an edit to the profile's target, such as its `workspace_id`, the existing Claude API token remains bound as before. Running `ant auth login` again under the same profile mints a token for the new target.

```sh
ant profile set workspace_id wrkspc_01... --profile <name>
ant auth login --profile <name>
```